Saving only the JSON body of the last Claude Messages API call is not enough for code that refreshes the 5-minute prompt cache during pauses. Such a refresh, a keep-alive request sent with `max_tokens` at 0, has to repeat the original headers too, so the application should store headers and body together. One header matters in particular: when the body includes fields gated behind a beta, those fields are rejected unless the replay also carries the original request's `anthropic-beta` header.